**A predictable sequence for stream parsers**

Anyone writing a parser for incremental Claude output can rely on a stable order. The opening event announces the message, the middle stretch transmits its content blocks, at least one event updates top-level message fields, and one last event closes the stream. In the Claude Messages API these stages are `message_start`, the content block events, `message_delta` and `message_stop`. They travel as server-sent events (SSE), each pairing an event type name with JSON data, and they appear when the request includes `"stream": true`.